**How to Prepare for a Management Presentation with dd-meeting-prep**

The `dd-meeting-prep` skill, from the private-equity plugin in Anthropic's anthropics/financial-services repository, builds a question list for a meeting with a target company's management.

**Supply the context.** The skill has Claude begin by asking for five things. Name the meeting type, here a management presentation (the other options are expert call, customer reference, advisor check-in and site visit). List the attendees from the target company or third party. Say whether the focus is a full business overview or a financial, commercial, operational or tech workstream. Describe what you already know from prior meetings, the CIM (confidential information memorandum) and data room findings. State your key concerns.

**Review the six topic groups.** Questions are arranged by priority and topic. A management presentation uses Business Overview as a warm-up, followed by Revenue & Growth, Competitive Positioning, Operations & Team, Financial Deep-Dive and Forward Look.

**Check the commercial questions.** Revenue & Growth asks for revenue by customer, segment and geography, and includes "What's driving growth? Price vs. volume vs. new customers". It also covers the sales cycle, the trend in win rate, and the biggest growth opportunities in the next 3-5 years. Competitive Positioning has three questions: "Who do you lose deals to and why?", "What's your moat? How defensible is it?" and "How do customers evaluate you vs. alternatives?"

**Trim the list.** The skill advises a maximum of 15-20 questions, on the grounds that a 60-90 minute session will not get through more.